**Q: Does Claude Code's code review post comments on GitLab, or is a merge request unsupported?**

It posts them, starting with Claude Code 2.1.257. That release improved this command to handle GitLab merge requests:

```
/code-review --comment
```

When the target is a GitLab merge request, Claude Code posts its review findings via `glab mr note`. Before 2.1.257, the same command reported such a target as unsupported. If you saw that response on an earlier version, it reflected the old behavior, and the 2.1.257 release replaced it with posting the findings on the merge request.